**Tracing session thread requests**

Streaming a thread's events in the Sessions API uses `GET /v1/sessions/{session_id}/threads/{thread_id}/stream`, a path with no `events` segment, yet its OpenTelemetry span is `anthropic.sessions.threads.events.stream`. A `GET` on `/v1/sessions/{session_id}/threads/{thread_id}/events` is `anthropic.sessions.threads.events.list`. Archiving with `POST /v1/sessions/{session_id}/threads/{thread_id}/archive` is `anthropic.sessions.threads.archive`. Fetching one thread with `GET /v1/sessions/{session_id}/threads/{thread_id}` is `anthropic.sessions.threads.retrieve`, and `GET /v1/sessions/{session_id}/threads` is `anthropic.sessions.threads.list`. The Claude API and the Anthropic SDK both emit these spans.